Re-sending identical file contents with every call is avoidable on Claude Platform. Picture a support tool that answers dozens of separate questions about one product manual: it can upload the manual once, keep the identifier that comes back, and put that identifier in a content block of each Messages API request. The identifier field is called `file_id`, and the feature that accepts the one-time upload and makes such references possible is the Files API.